An identity engineer at a retailer copied validation rules from the company's gateway to its authorization server. The gateway accepts Claude's requests, but the authorization server refuses the exchange because the token's declared type isn't the one the copied rule expects.

The cause can be the `typ` header of the identity token that Claude Tag presents through Federated agent access. Its value depends on the receiving system:

| Receiver | `typ` header |
| :- | :- |
| Gateway, AWS, Google Cloud | `JWT` |
| Authorization server | `oauth-wag+jwt` or `JWT` |

An authorization server receives one of the two values depending on the organization, so it should accept both. The engineer widens the authorization server's rule to allow `oauth-wag+jwt` as well as `JWT`. The gateway's rule can stay as it is, since a gateway receives `JWT`.